**Do uploads and artifacts outlive the chat a user deleted?**

*My exporter saw `deleted_at` filled in, and I'm wondering whether to go after the attachments anyway.*

Generally they don't. Deleting a chat in claude.ai takes its message content, attached files, tool-generated files and artifacts with it. Exceptions exist, and the Compliance API documentation describes them as content that remains after a delete, so read that list before assuming every trace is removed.

As for the exporter, a chat that the Compliance API returns with `deleted_at` populated has no content left to fetch. Handle the row as a deletion in your Claude Enterprise export rather than as an update to an existing chat.